One Go codebase powers both halves of a crossword site: an overnight batch that writes clues and a live hint box where text should appear as it is produced. The developer assumed two different request builders were needed.

With the Anthropic Go SDK, a single `anthropic.MessageNewParams` value works for either style of call to the Claude API:

```go
ctx := context.TODO()
params := anthropic.MessageNewParams{
	Model:     anthropic.ModelClaudeOpus5_6,
	MaxTokens: 1024,
	Messages: []anthropic.MessageParam{
		anthropic.NewUserMessage(anthropic.NewTextBlock("Write a clue for OTTER.")),
	},
}

message, err := client.Messages.New(ctx, params)

stream := client.Messages.NewStreaming(ctx, params)
```

The return values differ. `New` gives back a message and an error, which suits the batch. `NewStreaming` gives back only a stream, and any failure is read from `stream.Err()` after iterating. Each call takes a context first. Cancellation in this SDK is context-based, so the hint box can pass a cancellable context in place of `context.TODO()`.